A diagnostic report that has a `verdict` line and lacks a `no_verdict` line shows that Google Cloud's Agent Platform reviews actions for a model in Claude Desktop on 3P. To keep Auto mode working after Claude Code's built-in safety check ends on February 16, 2027, administrators first confirm this result for every user-selectable model by starting a Code session in Auto mode. The **Server-side Auto mode checks** setting does nothing with this provider. Gateway advice in the results table applies to any proxy configured through a base URL key. The procedure is called **Test Auto mode checks on one device**.